Dispatchers at a taxi cooperative edit a shared road-closure note that their agent relies on. A dispatcher may leave the edit form open for twenty minutes, then save over a change that someone else made in the meantime. The developer is sketching a lock table to prevent it.

Claude Managed Agents memory stores (beta) can do that check during the write. The note is a memory, and UpdateMemory accepts an optional `precondition` carrying the content hash the editor started from:

```
POST /v1/memory_stores/{memory_store_id}/memories/{memory_id}
anthropic-beta: agent-memory-2026-07-22

{"content": "...", "precondition": {"type": "content_sha256", "content_sha256": "..."}}
```

If the hash does not match, the update is rejected with `409` `memory_precondition_failed_error`, and the form can reload the note before the dispatcher tries again. Update is the only memory operation that takes `precondition`; create does not accept it.